**Doesn't Polywhaler put out a once-a-day Bitcoin prediction? Can Claude pull it?**

Claude can pull it, but the forecast is hourly, not daily. The Polywhaler plugin for Claude provides Polywhaler's hourly Bitcoin price forecast, which is fitted to price markets on two prediction markets, Polymarket and Kalshi.

Two kinds of supporting data come with it. One is the forecast's source markets, and the other is its history. The daily item in the plugin is a different feature: The Prophet's briefings, which Polywhaler lists with its market data. The forecast is Polywhaler's own, and Claude reads it through the plugin.